Halfway through a session, a game studio's localization helper quits while a long translation check is still working in the background. No request failed, and the developer can't see why the conversation ended.

The place to look is the stop reason of the last Claude Messages API response, which says why Claude stopped. Some stop reasons, such as `max_tokens` and `refusal`, end an async tool loop early. Such a loop runs slow tools in the background on models that support async tools, and the application has to handle these exits.

For `max_tokens`, the fix is to raise `max_tokens` and run the program again. Whatever the reason, cleanup code should add any unsent final results to `messages`, stop the running work, and end each stopped call with a `failed` result. In Python, with the application's own functions:

```python
try:
    run_loop()
finally:
    end_running_calls()
```

To resume the conversation later, the application saves `messages` right after this cleanup.